`.mcp.json` at the repository root is where MCP servers are defined at project scope so that Claude Code can use them inside a dev container. The file is checked in next to the dev container configuration. Two follow-up steps depend on the server type. Local stdio servers need the binaries they depend on installed by the Dockerfile, and remote servers need their domains added to the container's network allowlist.